Recent Activity is a section of the contact profile defined by the contact-research skill in the partner-built Common Room plugin (anthropics/knowledge-work-plugins). It is included when Common Room returned activity, and it covers the last 60 days in 3–5 bullets that carry dates. The skill instructs Claude to lead with this activity and to flag it when the newest item is more than 30 days old.

```
**Recent Activity** (last 60 days) [If activity returned]
[3–5 bullets with dates; lead with this, and flag it when the newest is over 30 days old]
```